Remove the standard timing and advice blocks from the system prompt before pasting in the coding-focused alternative, since the alternative already covers call timing and the handling of advice. It also ends with two extra paragraphs: one about design questions that touch no file, and a Hard rule about consulting before the first write. This applies when Claude Haiku 4.5 is the executor (the model doing the work) on mostly coding or write tasks with the Claude API's beta advisor tool. The replacement text is Anthropic's Haiku coding block.